# Specification: lint rules for Claude API request builders

A team that calls several Claude models can catch known failures before a request is sent. Each rule below states what to flag, the error it prevents and the suggested correction.

| Rule | Flag when | Prevents | Suggest |
|---|---|---|---|
| R1 | An API key literal appears in source code | 401 after the key leaks | Read it from an environment variable such as `ANTHROPIC_API_KEY` |
| R2 | The first entry in `messages` has role `assistant` | 400 | Begin with a `user` message |
| R3 | `temperature`, `top_p` or `top_k` targets a group A model | 400 | Delete the parameter |
| R4 | `budget_tokens` targets a group A model | 400 | `thinking: {type: "adaptive"}` |
| R5 | `between_tools` targets anything but Claude Sonnet 5.5, or effort is `xhigh` or `max` | 400 | Omit `thinking` |

Group A consists of Claude Opus 5.6, Claude Sonnet 5.6, Claude Opus 5.5, Claude Opus 5, Fable 5/5.1/5.2, Opus 4.8 and Opus 4.7.

R5 has a companion check. `thinking: {type: "between_tools"}` is how Claude Sonnet 5.5 runs with thinking off, and it holds only at effort `high` or below, with no further `thinking` field and no per-message effort change. A builder that cannot meet those terms can keep thinking on and lower the effort.

R6 covers Claude Haiku 5.5 code inherited from Haiku 4.5 and flags three patterns, each a 400:

- `budget_tokens`: switch to `thinking: {type: "adaptive"}` plus `output_config.effort`.
- Sampling parameters with non-default values: remove them.
- Assistant prefill (a final `assistant` entry in `messages`): finish on a user turn and use structured outputs.